**The word "allowed" in `thinking_mismatch_allowed` sounds like permission. Does Claude's API officially tolerate our history edits?**

Don't read it as a standing pass. `thinking_mismatch_allowed` tells you that the preserved-thinking prefix check, which compares the conversation before a replayed `thinking` block with what the block's signature recorded, was only recorded for that request. This can happen when `prefix_mismatch_behavior` is left unset, and the defaults for that field differ by model and by surface.

A later request can get a 400 instead. So the useful response is to find what your harness changes in earlier content and fix it, and to set `prefix_mismatch_behavior` explicitly so production doesn't depend on a default. Afterwards, keep watching the entries or the 400s.